A small studio is choosing which of three ideas to build for Claude users: a tool that sends tips to creators in cryptocurrency, one that produces AI-generated voiceovers, and one that turns a written description into a flowchart. The goal is a listing in Anthropic's directory as an MCP connector, a server whose tools Claude can call.

Only the third idea is an accepted use case. The directory doesn't accept connectors that transfer money, cryptocurrency, or other financial assets, which excludes the tipping tool. It also doesn't accept connectors that generate images, video, or audio through AI models, which excludes the voiceovers.

Design tools that produce diagrams, charts, or UI mockups are allowed, so the flowchart tool can be submitted. It still has to meet the directory's other criteria on tool design and server behavior.